**Q: Which Zoom RTMS events cover transfers and conferences on Contact Center calls?**

They occupy values 18 to 28 of `RTMS_ZCC_VOICE_EVENT_TYPE`, the enum for Zoom Contact Center voice events. The RTMS reference in the partner-built Zoom plugin for Claude lists six transfer events:

- 18 `TRANSFER_INITIATED`
- 19 `TRANSFER_CANCELED`
- 20 `TRANSFER_ACCEPTED`
- 21 `TRANSFER_COMPLETED`
- 22 `TRANSFER_REJECTED`
- 23 `TRANSFER_TIMEOUT`

It then lists five conference events:

- 24 `CONFERENCE_CANCELED`
- 25 `CONFERENCE_PARTICIPANT_CANCELED`
- 26 `CONFERENCE_PARTICIPANT_INVITED`
- 27 `CONFERENCE_PARTICIPANT_REJECTED`
- 28 `CONFERENCE_PARTICIPANT_TIMEOUT`

An accepted transfer (20) and a completed transfer (21) are distinct events. Among the conference events, 24 refers to the conference being canceled, while 25 to 28 refer to a conference participant.